**Finding the right place to edit before updating a running MCP tunnel**

Updating a live Claude Enterprise MCP tunnel stack with minimal call interruption starts with an edit, and the deployment tool decides where that edit goes. If you deploy with Helm or `kubectl apply`, change `values.yaml`. With Argo CD, change the values inside the Application. A Docker Compose install takes edited config files, which live in `config/`. Kubernetes installs therefore roll out values, while Compose installs roll out files.